**How to prepare for Parts 2 and 3 of the ai-governance-legal cold-start interview**

The ai-governance-legal plugin in Anthropic's claude-for-legal repository builds its practice profile from an interview, started with this command:

```
/ai-governance-legal:cold-start-interview
```

These steps get the answers ready for Part 2 (regulatory footprint) and Part 3 (use case registry and red lines).

1. **List your US states.** Claude is instructed to ask where in the US the company operates, then to research the AI, biometrics and automated-decision laws that are in effect or pending in each of those states.

2. **Know your sector.** Expect a question about it, followed by research into AI guidance from the regulators for that sector. The skill's examples are healthcare, financial services, education, employment and critical infrastructure.

3. **Collect open regulatory matters.** The interview asks whether any regulator knows the company by name through investigations, voluntary commitments or consent orders relating to AI. It also asks about pending procurement requirements, such as government contracts that require AI certifications.

4. **Find any existing document.** Part 3 takes 4-5 minutes and begins by asking for an AI use case registry, an AI policy, or a list of approved/prohibited AI tools. You can paste the contents, give a file path or say "no." When you share one, Claude extracts its positions and skips the scenarios that it already covers.

5. **Describe your approval process.** You will be asked whether it is tiered, with some things approved by the team, some going to legal and some needing the board, or whether it runs case by case.

If you did not upload a registry, Part 3 closes with an offer to write up a standalone use-case registry and red-lines doc. It sorts uses into approved, conditional and never, so that product teams and PMs can check it before proposing something.